An automated pipeline at a textbook-rental startup closes the pods' direct path to Anthropic as soon as it sees a sign-in message in the log. It manages a Helm-installed Claude Enterprise MCP tunnel that is moving to a forward proxy, and it is watching the wrong signal.

`relay authenticated` shows only that Anthropic accepted the connect token. A tunnel client without the proxy's address connects directly, still logs that line, and loses its connection when the egress policy closes the route. The proper gate is the `doctor` command. Once the rollout has ended and no old pod remains, run it on each pod, substituting another install name for `mcp-tunnel` if needed:

```bash
kubectl -n mcp-tunnel exec <pod> -c tunnel-client -- \
  /tunnel-client doctor --config /etc/tunnel-client/config/tunnel-client-config.yaml
```

It passes when both `relay.anthropic.com` hostnames have a `path` line naming the proxy and an `auth` line starting with `OK`. `SKIP` on `path` lines is normal.